**Q: Here's a snag. My main agent is still a pure router whose prompt forbids it from answering users, but my new subagent tool requires a serial number the user may not have given. What does single-agent-loop-kit suggest?**

Step 4 of the skill in Anthropic's single-agent-loop-kit anticipates this. If no fold has happened yet (no subagent has been turned into a skill and tools in the main agent), the main agent may still be a router told never to answer the user itself. A required field on the tool can then force it to ask the user for something. The skill's instruction is to allow exactly that, in one sentence of the main agent's prompt, and to say so in `change.md`, the file recording what the variant changed.